**The `peer-video-state-change` event**

`peer-video-state-change` is the Zoom Video SDK for Web event for participant video changes, and the Zoom plugin's video-sdk skill in Anthropic's knowledge-work-plugins repository marks listening to it as critical. Its payload carries an `action` and a `userId`. When `payload.action === 'Start'`, the handler attaches that user's video and appends the returned element. For any other action, it detaches the video.

```javascript
client.on('peer-video-state-change', async (payload) => {
  if (payload.action === 'Start') {
    const element = await stream.attachVideo(payload.userId, VideoQuality.Video_360P);
    container.appendChild(element);
  } else {
    await stream.detachVideo(payload.userId);
  }
});
```